**I just sent my remote MCP server to Anthropic's directory. What happens to it now? Does it go live by itself?**

It doesn't go live by itself, because publishing is your step. Every MCP connector submission (one remote MCP server, submitted by its URL in the developer portal at claude.ai/directory/manage) is scanned automatically for policy compliance. By default it is then approved as a Community connector. Once that approval is in place, you publish the listing. Community is the default outcome and not the only one, since Anthropic may escalate a listing to Verified review. The portal shows your submission's current state, so look there to see when the connector is ready for you to publish.